Still early in building a rules-checking agent for a board game publisher, a developer has no front end at all. His test session is waiting for a yes or no on a shell command, and writing a web form just to answer it feels like a detour.

Claude Managed Agents (beta) offers an interactive route from the terminal:

```
ant beta:sessions connect
```

The command connects to a session, shows the waiting call, and sends the `user.tool_confirmation` event once he allows or denies it. That is the same event an application would otherwise send in code, with the tool-use event ID in `tool_use_id` and `"allow"` or `"deny"` in `result`. Calls wait like this when they evaluate to `ask`, which occurs under the `always_ask` permission policy, or under `auto` when the server reaches no determination.